**Is the installation setting the Plugin's own or the marketplace default?**

An organization-owned Plugin in Claude Enterprise may lack its own organization-wide installation setting, in which case `organization_installation_preference` reports the default of its plugin marketplace. The Plugins API flags that situation with a separate field that reads true for as long as it lasts: `organization_installation_preference_inherited`. Member-owned Plugins return null there. Organizations on Claude Platform (Claude Console), and any with HIPAA readiness enabled, have no access to this API.